**Design note: one user message for a whole ticket queue**

*Context.* The Claude Cookbook tutorial "Automatic context compaction" (November 24, 2025) needed a long, tool-heavy task to show how context grows. Its first experiment was a baseline in which `claude-sonnet-4-6` acted as a customer service agent for 5 tickets, through the Anthropic Python SDK's beta tool runner and without `compaction_control`, the parameter that summarizes history automatically.

*Prompt structure.* A single user message directs the entire run. It is stored in a list typed with `BetaMessageParam`, shown here in shortened form:

```python
from anthropic.types.beta import BetaMessageParam

num_tickets = 5
messages: list[BetaMessageParam] = [
    {
        "role": "user",
        "content": f"""You are an AI customer service agent.
1. **Fetch ticket**: Call get_next_ticket()
2. **Classify**: Call classify_ticket()
3. **Research**: Call search_knowledge_base()
4. **Prioritize**: Call set_priority()
5. **Route**: Call route_to_team()
6. **Draft**: Call draft_response()
7. **Complete**: Call mark_complete()
8. **Continue**: Immediately fetch the next ticket and repeat
- Process tickets ONE AT A TIME in sequence
- Complete ALL 7 steps for each ticket before moving to the next
- Keep fetching and processing tickets until you get an error that the queue is empty
- There are {num_tickets} tickets total - process all of them""",
    }
]
```

*Choices worth noting.* Steps 1 to 7 each name the exact tool to call, and step 8 loops back to the start. The rules set the order of work, forbid leaving a ticket half done, and define the stopping signal as the empty-queue error.

*Measured result.* All five tickets were processed in 37 turns. Input summed across those turns came to 204,416 tokens and output to 4,422, which makes 208,838 tokens in total.